**Limits of model graders**

Model graders, AI models that score outputs in a prompt evaluation through an additional API call, can be somewhat capricious. They might also benefit from better guidance. Claude Academy's course on Claude with Google Cloud's Vertex AI still treats them as worthwhile, because they provide a starting point for objective evaluation, one that can be iterated on and improved.